# Post-incident review: the empty subagent panel

**System:** an internal dashboard that calls Claude Managed Agents (beta, header `managed-agents-2026-04-01`) over raw HTTP and shows live previews, meaning response text rendered from event deltas while the model is still generating.

**What happened.** After the team moved to a multiagent session, in which every session thread has its own event stream, the subagent panel showed no live text.

**First cause: wrong connection.** The panel filtered events from the session-level stream. A connection previews only the thread that it reads, and the session-level stream previews the primary thread. Child-thread previews are never cross-posted there, so the filter had nothing to match.

**Second cause: wrong path.** The first fix built a thread URL by appending `/events/stream` and received a 404. That suffix exists only at the session level:

```text
Session: GET /v1/sessions/{session_id}/events/stream
Thread:  GET /v1/sessions/{session_id}/threads/{thread_id}/stream
```

No `/threads/{thread_id}/events/stream` endpoint exists. The team also confirmed that the beta header was present, since thread endpoints return 404 when a request carries no managed-agents beta header.

**Changes made.**

1. The dashboard lists threads with `GET /v1/sessions/{session_id}/threads` and sorts them by `parent_thread_id`. Null marks the primary thread, and any other value marks a child.
2. Each subagent panel opens its own thread stream with `?event_deltas%5B%5D=agent.message`, the percent-encoded form of `event_deltas[]`. Opting in applies per connection, so the parameter is sent every time.
3. Thread readers stop on `session.thread_status_idle`, which is emitted when that thread's turn completes and the thread goes idle. The session-level reader still stops on `session.status_idle`.

**Known limit.** A stream opened after a model request has started receives no deltas for that in-flight event, and missed deltas cannot be requested again. In that case the panel renders the buffered `agent.message`, the complete event emitted after the request finishes.